A freelance developer named Tomás has inherited a client's booking app built on Convex. He works in Claude Code and has two wishes: help writing new Convex code, and some way of watching for errors that appear only while the app is running. He would prefer one package to several separate tools.

The official Convex plugin for Claude Code, made by Convex, bundles four components. It includes Convex skills, a subagent called `convex-expert` for writing code, a runtime-error monitor, and MCP access. Two of these match his wishes directly: `convex-expert` is the part meant for code-writing, and the runtime-error monitor is the part concerned with errors at run time. The skills and the MCP access come in the same plugin, which is listed as Convex in the plugin marketplace on claude.com.